A game studio generates quest dialogue through the Claude API and is testing for a cheaper setup. The lead cannot tell whether an expensive model tier might pay off, and leans toward skipping it to protect the eval budget.

When in doubt, the tier stays. The cost-plausibility screen for a model × effort search is one-sided by design because the two mistakes differ in price. Including a tier wrongly is cheap: the entry probe is its cheapest cell, at low effort, and a fail there prunes a whole effort column, since lower tiers are presumed to fail too. Excluding a tier wrongly is silent. Only the on-fail extension trigger can catch it, and that fires when the top row's low cell fails and the row's passing cells price near the excluded tier.